**If a workspace leaves our bucket, where can its data go instead?**

*Comparing options before a planning meeting. We use customer-owned storage with Enterprise Frontier Safeguards and manage it in the Claude Console.*

The workspace's **Data retention** page offers up to three destinations:

- **A different bucket**, picked under **Sealed Safety Data storage**. Discuss this with your Anthropic account team before you select it.
- **The Anthropic managed card.** Choosing it takes the workspace off Enterprise Frontier Safeguards (EFS, in beta), and it can also turn Anthropic Human Review back on.
- **The Legacy ZDR card** (Legacy Zero Data Retention), which is a choice only when the page lists it. It also takes the workspace off EFS.

For your meeting, the main point is that both cards end the workspace's use of EFS, so neither is only a change of storage location.